**Our MCP Interest Group picked its own facilitators. Can anyone outside the group change who's listed?**

Yes, the Core Maintainers can. SEP-1302, created on 2025-08-05 to formalize these groups in Model Context Protocol governance, reserves to them the right to modify the list of Facilitators and Maintainers at any time. That right covers every Working Group and every Interest Group.

It applies to both roles: the Facilitator, an informal position for shepherding discussion that anyone can self-nominate into, and the Maintainer, an official representative from the MCP steering group. SEP-1302 has Final status and is preserved as a historical record, so later changes aren't reflected in it.